A large organization's Claude Code records for one day may not fit in a single response. To continue, the client leaves the date unchanged and adds the opaque token that the last response returned in `next_page`:

```bash
curl "https://api.anthropic.com/v1/organizations/usage_report/claude_code?\
starting_at=2025-09-08&\
page=page_MjAyNS0wNS0xNFQwMDowMDowMFo=" \
  -H "anthropic-version: 2026-10-21" \
  -H "x-api-key: $ANTHROPIC_ADMIN_KEY"
```

The token goes in `page`, and this mechanism is the stable, cursor-based pagination of the Claude Code Analytics API.